Project-level work spanning files and apps usually comes late in a financial firm's Claude pilot, and that is when Claude Cowork tends to enter. Before it, teams bring in the Microsoft 365 add-ins for Excel, PowerPoint, Word and Outlook, where Anthropic says the bulk of front- and back-office work happens. Earlier still come skills and plugins, chosen for low risk and high reuse. Anthropic describes this order as holding in most pilots in the Claude adoption roadmap of its guide "Claude for the financial industry."